**Q: A teammate keeps saying "fallback model" in our Claude API design review. Is that simply my identical request pointed at another model ID?**

Partly. A fallback model takes over a request that another model refused, but the request sometimes has to change at the handover. Anthropic's "Fallback models" reference covers which models can take over and what to change.

Fast mode (`speed="fast"`) is one example. With the Python SDK's client-side middleware below, a fast mode request that Claude Opus 5.5 refuses goes to Claude Opus 4.8 at standard speed, because `None` strips `speed` from the retry. An entry that omits `speed` retries at `"fast"`, which returns a 400 error on a model without fast mode.

```python
from anthropic import Anthropic, BetaRefusalFallbackMiddleware

client = Anthropic(
    middleware=[
        BetaRefusalFallbackMiddleware([{"model": "claude-opus-4-8", "speed": None}]),
    ],
)

response = client.beta.messages.create(
    model="claude-opus-5-5",
    max_tokens=1024,
    speed="fast",
    messages=[{"role": "user", "content": "How do I prevent buffer overflows in C?"}],
)
print("Served by", response.model)
```